Hoping to update ten menu items at once, a developer of a food-truck site manager on `claude-opus-5-6` switched on the option that starts actions during streaming. The timing log still showed one action finishing before the next began.

That option is early start in the SDK tool runner: `stream=True` with `run_tools_eagerly=True` in Python, `stream: true` with `runToolsEagerly: true` in TypeScript. It applies to the browser and computer toolsets, both in beta. It moves the moment a call can begin, and it leaves the way a toolset runs its calls alone.

A toolset still executes its calls singly, in the order Claude wrote them, so a click on a field comes before the typing into it. If one call fails, that toolset's remaining calls in the turn are stopped, exactly as without early start.